**Why Claude can click and type but not upload a file**

A developer may notice that Claude navigates and clicks in their browser yet has no member tool for uploading files, running JavaScript, or reading the console or network activity. Those abilities are switched off by default and stay absent until explicitly enabled. They correspond to `file_upload`, `javascript_exec`, `read_console` and `read_network`. The first two should remain disabled as a security precaution unless the task calls for them. All four count among the 31 members that the Claude API's `browser_toolset_20260801` entry declares.